# Reading an access log: two visits from Claude to a connector's authorization server

Suppose a recipe service runs a connector for Claude with sign-up through Claude, a beta feature whose parameters can still change. Its authorization server logs two requests a minute apart. In both, `CLAUDE_CLIENT_ID` stands for the client ID that the server uses for Claude, which is different from the client ID of the service's own OAuth app.

```text
https://auth.example.com/authorize?response_type=code&client_id=CLAUDE_CLIENT_ID&...&idp_hint=claude
https://auth.example.com/authorize?response_type=code&client_id=CLAUDE_CLIENT_ID&...
```

**What happened before the log lines.** A person who adds the connector from the Connectors Directory or from a chat suggestion meets a dialog box in Claude. It offers **Continue with Claude**, which lets a new user sign up for the recipe service on the spot, and **Use a different login**.

**The first line.** It ends in `idp_hint=claude`, which Claude adds when the person picks **Continue with Claude**. The server is being asked to sign the person in with Claude and pass over its own login form.

**The second line.** It has no such parameter, as expected after **Use a different login**.

**What both lines share.** Each is Claude's request, the outer of two requests, and it asks for access to the person's account with the recipe service. The log won't show a different request for each place that displays the dialog box, because all of them send the same one, and a single implementation handles them.

**What the log doesn't show.** To sign the first visitor in with Claude, the service sends a request of its own, nested inside Claude's. That sign-in request goes to `auth.claude.com`, asks who the person is, and is approved by the person on Claude's approval page.